**How do I find out whether my Managed Agents outcome has finished grading?**

You have two options in Claude Managed Agents (beta). An outcome is a task plus rubric that a separate grader scores after each iteration of the agent's work. The push route is to watch the session's event stream for `span.outcome_evaluation_end` events, which the grader emits each time it finishes scoring an iteration. Each carries a `result` such as `satisfied` or `needs_revision`. The pull route is to poll: retrieve the session and read its `outcome_evaluations` list. Streaming suits a client that is already consuming events through `sessions.events.stream`, while polling works for code that holds no open stream and only checks in occasionally.